**Which beta flag do Anthropic's organization webhook management calls need? Only on create, or on reads too?**

All of them, reads included. Organization webhooks are in beta on the Claude API, and every Admin API request under `/v1/organizations/webhooks` (list, create, get, update, delete, and replacing the signing secret) must carry this header:

```
anthropic-beta: webhooks-2026-10-07
```

You only add it by hand when you build the HTTP request yourself. Anthropic's SDK and CLI attach it for you, so a Python SDK call such as `client.beta.organization.webhooks.list()` needs no extra header. If you later fetch a storage bucket in response to an event, that request uses a different value, `efs-2026-10-01`.